A codebase architecture explorer and a microservices map are two of the example topics in the code-map template of Anthropic's Playground plugin. The template guides code maps, interactive HTML diagrams of nodes and connections. The codebase architecture explorer shows modules, imports and data flow. The microservices map shows services, queues, databases and API gateways.